Someone who wants to work in a spreadsheet with Claude, or to make a slide deck, will find both activities offered together in one step of a Claude Academy collection. The learner chooses a single activity of the two. That step is titled "Set up your everyday tools", and it belongs to the "claude-for-work" collection at academy.claude.com/collections/claude-for-work.